**Q: Since the empty effort message ignores placement rules, does an instruction message sitting beside it get a free pass too?**

No, and the effort message loses its own exemption in that arrangement. In the Claude API, a per-message effort change (`role: "system"`, `content: []`, `output_config: {effort: ...}`, beta `mid-conversation-output-config-2026-07-01`, supported models and platforms only) is exempt only while it stands alone. Next to a system message that has content, both messages follow the mid-conversation placement rules.

Under those rules, a system message must follow a `role: "user"` message or an `assistant` message ending in server-tool use. It must be the last entry in `messages` or be followed by an `assistant` turn, and it cannot be `messages[0]`.